**Does gVisor slow everything down?**

*A colleague told me gVisor makes any workload crawl, so we ruled it out for our Claude Agent SDK service. Was that right?*

Not as a blanket rule, because the overhead depends on the workload. gVisor intercepts system calls (syscalls) in userspace, so the cost follows how a Claude Code or Agent SDK container uses them:

| Workload | Overhead |
| - | - |
| CPU-bound computation | About 0%, with no syscall interception |
| Simple syscalls | About 2× slower |
| File I/O intensive | Up to 10-200× slower for heavy open/close patterns |

Your colleague's warning fits work that opens and closes files heavily, but pure computation is barely affected. In multi-tenant environments, or when the agent processes untrusted content, the additional isolation is often worth the overhead.